Priya, a backend developer, asks Claude Code to refactor a payments module. Nothing appears for minutes, and then the turn ends with this:

```text
API Error: No response from API (waited 3m, then 10m on the retry). If a proxy or gateway on your network holds responses until they complete, raise API_TIMEOUT_MS or CLAUDE_STREAM_FIRST_BYTE_TIMEOUT_MS to wait longer.
```

Her request was a streaming request, and the API sent no response headers before the first-byte deadline, the time Claude Code allows for the start of a reply. Rather than sit out the full `API_TIMEOUT_MS` request timeout, Claude Code aborts such a request and resends it if the retry budget allows. The message appears when the retry misses its deadline too. The durations, shown in v2.1.261 and later, report each attempt: three minutes first, then ten on the retry.